A sales enablement lead reviews the plugins that account executives submit to their Claude organization. He suspects that a new "call prep" plugin repeats something already in the library, and he has been scrolling the whole list by hand to check.

Claude flags this for reviewers on Team and Enterprise plans. Under **Requests** in **Organization settings**, a pending publish request that looks similar to other items in the organization carries the tag **Possible duplicate**. When he opens the request, its review page lists up to three similar items, and each one has a **Compare** link.

He can use those links to see how the submission differs before selecting **Approve** or **Deny**. If he denies it, the reason he enters appears on the member's plugin page. Reviewing requires being an Owner or Primary Owner, or on Enterprise holding a custom role that includes managing the organization's libraries.